**Which environment variables configure the client for Claude Models on Google Cloud (Anthropic managed), and what happens if code also sets a value?**

Four settings exist, and each has a variable:

| Setting | Variable |
| --- | --- |
| Project ID | `ANTHROPIC_GOOGLE_CLOUD_PROJECT` |
| Workspace ID | `ANTHROPIC_GOOGLE_CLOUD_WORKSPACE_ID` |
| Location | `ANTHROPIC_GOOGLE_CLOUD_LOCATION` |
| Base URL | `ANTHROPIC_GOOGLE_CLOUD_BASE_URL` |

Code takes priority. Whatever you pass while creating the client beats the matching variable. In this Python example, the beta SDK client uses `my-project-id` even when the shell exports another project, and it still reads the workspace ID from the environment:

```python
from anthropic import AnthropicGoogleCloud

client = AnthropicGoogleCloud(project="my-project-id")
```

Location defaults to `global`, and an unset base URL is derived from the other three settings.